**CircleCI connector: status checks and rollbacks**

The CircleCI connector, which links Claude to a user's CI/CD pipelines through a remote server hosted by CircleCI, accepts both questions and actions. Its Claude marketplace listing gives one example of each. A user can ask Claude to check the latest pipeline status for a project, or ask it to roll back a deployment. Either request is made without leaving the conversation with Claude.